The Brisk Teaching connector for Claude works from a description, according to its listing in the Claude marketplace. A user describes what they need, which can be an interactive student activity, a quiz, a standards-aligned lesson or other material, and Brisk builds it in that user's account. The listing says the result comes with easy-to-share links. Users can then edit and refine what was built and bring it to their students whenever they are ready.